With a blank editor open, a backend developer is ready to write up task cancellation for the Model Context Protocol (MCP) and is unsure where the file belongs. The write-up is a Specification Enhancement Proposal (SEP), and it starts from a template in the `modelcontextprotocol/modelcontextprotocol` specification repository.

He copies `seps/TEMPLATE.md` to `seps/0000-<slug>.md`, fills it in, and opens a pull request against that repository. The title follows the form `sep: <description>`:

```
sep: propose task cancellation
```

One condition decides who opens the pull request. An author who is not a member of the `modelcontextprotocol` GitHub organization asks the working group's leads or the sponsor to open it and to name them as the author. If the developer is outside the organization, he hands over his filled-in file that way.